MCP connector availability in the Messages API spans four platforms: the Claude API, Claude Platform on AWS, Claude Models on Google Cloud (Anthropic managed), and Microsoft Foundry. The connector links Claude to remote Model Context Protocol (MCP) servers without an MCP client of your own. All models are supported on each platform, and the status is beta for every one of them, so a beta header such as `mcp-client-2026-11-21` is required whichever model the request names.